**My plan is to block Claude Mobile apps org-wide, then give five people a custom role that unblocks them. That works, right?**

It doesn't. When the organization's Mobile app restriction setting and a user's custom roles differ, the most restrictive option applies. A role can add to the organization's restriction but can't loosen it, and one restricting role is enough to block someone.

Build it the other way around, on an Enterprise plan, since restricting by role is Enterprise only. Leave the organization at No restriction. Assign a custom role with a restriction to a group that contains everyone except those five people. Then change the role of each person in that group to Custom on the Members page.